**Q: I host my app on Render. Is there a plugin in the Claude marketplace for that, and what is it supposed to do?**

Yes, there is. The plugin marketplace on claude.com has a listing called Render, found at claude.com/marketplace/plugins/render. According to that listing, its purpose covers three jobs for applications that run on Render: getting them deployed, debugging them, and monitoring them. In the listing's own words, the plugin is there to "Deploy, debug, and monitor applications on Render." So deployment is only one part of its stated scope. Tracking down problems in a Render application and keeping watch on it are the other two.